# Code review: pausing a deployment on Claude Platform on AWS

The pull request adds a script that pauses a Claude Managed Agents (beta) deployment and logs details from the reply. The first draft sent an API key as a bearer token to `api.anthropic.com`, although the team runs on Claude Platform on AWS.

**Comment 1: host and signing.** On Claude Platform on AWS, the pause call goes to the regional host and is signed with SigV4. Replace the draft with this request:

```bash
curl https://aws-external-anthropic.$AWS_REGION.api.aws/v1/deployments/$DEPLOYMENT_ID/pause \
    -X POST \
    -H 'anthropic-version: 2026-10-21' \
    -H 'anthropic-beta: managed-agents-2026-04-01' \
    --aws-sigv4 "aws:amz:$AWS_REGION:aws-external-anthropic" \
    --user "$AWS_ACCESS_KEY_ID:$AWS_SECRET_ACCESS_KEY" \
    -H "x-amz-security-token: $AWS_SESSION_TOKEN" \
    -H "anthropic-workspace-id: $ANTHROPIC_AWS_WORKSPACE_ID"
```

**Comment 2: headers.** Pause Deployment defines `anthropic-version` (string), `anthropic-beta` (array of beta names) and `anthropic-workspace-id` (string), each optional. The AWS request above sends all three, with version `2026-10-21` and beta `managed-agents-2026-04-01`.

**Comment 3: the agent field.** The log line treats `agent` as a string. It is an object with an `id` starting with `agent_`, `type` set to `"agent"` and a `version` number, so log the `id` and `version` separately. By contrast, `environment_id` is a plain `env_` string, and `vault_ids` is an array of `vlt_` IDs.

**Comment 4: the budget.** The draft prints "$2500" for this value:

```json
{"type": "limit", "max_list_cost": {"amount": "2500", "currency": "USD"}}
```

That figure is a hundred times too large. The `amount` is a string counted in cents, so `"2500"` means $25. Parse it as a number and divide by 100 before displaying dollars.